**Entries in `session_crons` for Claude Code Stop hooks**

`session_crons` is an array in the input of a Claude Code `Stop` hook. Each entry describes one session-scoped scheduled wakeup, sourced from `CronCreate`, `ScheduleWakeup`, or `/loop`. The `id` identifies the cron task and `schedule` is a cron expression. `recurring` is `false` for one-shot wakeups whose schedule encodes a single fire time and `true` for tasks that re-fire on every match. `prompt` is submitted when the cron fires and is capped at 1000 characters with a `… [+N chars]` marker.

```json
{
  "id": "cron-001",
  "schedule": "0 9 * * 1-5",
  "recurring": true,
  "prompt": "check the build"
}
```